# Decision guide: controlling plugins, skills and MCP servers in Claude Code 2.1.359

Claude Code 2.1.359 (January 5, 2027) changed several controls over built-in and added components. Find the goal, then use the matching control.

**You want `/insights` gone.** The release turned `/insights` into a built-in plugin, which you can switch off in `/plugin`. If you keep it, note that it began writing findings and advice in the language chosen in `/config`, and showing where each suggested CLAUDE.md addition should go.

**You want bundled skills off.** Use the `disableBundledSkills` setting or the `CLAUDE_CODE_DISABLE_BUNDLED_SKILLS` environment variable. Both were widened to cover skills shipped inside built-in plugins, for example `/plugin-authoring`, so check that you can do without those too.

**You want marketplace plugins held at one commit.** When a marketplace's `ref` is a commit id, plugins listed with that marketplace's own git address began staying at the same commit. To put one such plugin somewhere else, have it name its own `ref` or `sha`.

**You want a local MCP server to start.** Write full paths in its settings. In some cases where the settings held an unexpanded variable such as `%NAME%`, the server stopped starting or skipped a search-path entry, and the message advised writing the full path.

**You delegate work to the built-in `general-purpose` agent.** Its instructions changed in this version. It had used a separate, shorter system prompt, and it moved to Claude Code's main system prompt.